**Compaction summaries carried learned knowledge forward**

A compaction summary is the single message that remains after SDK-based context compaction (`compaction_control` in the Anthropic Python SDK, 0.74.1 or later) clears an agent's history. In the November 24, 2025 Claude Cookbook demo, the summaries recorded knowledge learned during the task as well as progress. They listed key knowledge base facts, such as password reset links expiring in 1 hour. The second one also noted gaps, including that no shipping information was found, and team routing patterns. Both stated the remaining work. Server-side compaction was recommended for Opus 4.6.